**When to retest later and when to report**

Some failures of auto mode's server-side review on Claude Code self-hosted runners (a Team and Enterprise public beta) call for a later retest, followed by an issue report with the session's ID if the same reason comes back. That covers `auto mode server check` lines ending `off` with `rules_too_large`, `set_by_server`, `anthropic`, or anything other than `betas_off`, `variable_off` and `network_or_provider`. Claude Tag sessions for which Anthropic hasn't enabled the review need no change when they show `set_by_server` or `anthropic`. The line requires v2.1.341 or later on runner and session, and releases may reword it.